# Reviewer's Briefing: Details to Check in Zoom Meeting SDK Web Code

This briefing covers exact names in the Embed Meetings guide of the Zoom plugin for Claude, held in Anthropic's knowledge-work-plugins repository. It concerns the Zoom Meeting SDK's two web options: Component View, which embeds a meeting in a DOM element, and the full-page Client View.

**Password spelling.** The guide writes `password` in Component View's `client.join()` and `passWord`, with a capital W, in Client View's `ZoomMtg.join()`. The calling styles also differ: the full Component View example awaits the join, and the Client View example passes `success` and `error` callbacks.

**Meeting info.** In Component View, `customize.meetingInfo` lists the details to display. The example's values are 'topic', 'host', 'mn', 'pwd', 'telPwd', 'invite', 'participant', 'dc' and 'enctype'. Writing `meetingInfo: []` hides the meeting info.

**Video options.** These belong in the `customize` object passed to `client.init()`. The `video` key takes `isResizable`, `viewSizes` and `popper.disableDraggable`. Active speaker view, as the guide labels it, is `activeStateEnabledMode: { enabled: true }`, a sibling of `video` within `customize`.

```javascript
customize: {
  video: {
    isResizable: true,
    viewSizes: {
      default: { width: 1000, height: 600 },
      ribbon: { width: 300, height: 700 }
    }
  }
}
```

**Connection states.** Meeting status comes from 'connection-change', and the example handles three capitalized `state` values, with 'Closed' meaning that the meeting ended:

```javascript
client.on('connection-change', (payload) => {
  const { state } = payload;
  switch (state) {
    case 'Connected':
      console.log('Connected to meeting');
      break;
    case 'Reconnecting':
      console.log('Reconnecting...');
      break;
    case 'Closed':
      console.log('Meeting ended');
      handleMeetingEnd();
      break;
  }
});
```